**How to fetch one Claude Tag Bundle Domain with curl**

This procedure retrieves one Bundle Domain, a network rule of a Claude Tag Bundle, through the beta Get Bundle Domain endpoint of the Claude API.

1. Collect the two identifiers that go in the path. The Bundle's identifier, `bundle_id`, begins with `capp_`. The rule's identifier, `domain_id`, begins with `apr_`. Both are strings.

2. Store them in shell variables. The values below come from Anthropic's example response, so substitute your own:

```bash
BUNDLE_ID=capp_011CZkZjLP1cWxj5EtMmdgbq
DOMAIN_ID=apr_01SvpyRQK3nN6eH9uhRA7n1q
```

3. Make sure `ANTHROPIC_API_KEY` holds your API key. The request below sends it as a bearer token in the `Authorization` header.

4. Send the request:

```bash
curl https://api.anthropic.com/v1/organizations/claude_tag/bundles/$BUNDLE_ID/domains/$DOMAIN_ID \
    -H 'anthropic-version: 2026-10-21' \
    -H 'anthropic-beta: experimental-claude-tag-2026-10-21' \
    -H "Authorization: Bearer $ANTHROPIC_API_KEY"
```

Two of the three headers are listed as optional for this endpoint. `anthropic-version` takes a string, here `2026-10-21`. `anthropic-beta` takes an array of AnthropicBeta values, here the single value `experimental-claude-tag-2026-10-21`.

Pay attention to the quoting. The `Authorization` header is in double quotes so that the shell replaces `$ANTHROPIC_API_KEY` with the key, giving `Bearer` followed by the key itself. The other two headers contain no variables and use single quotes. The command needs no method flag, because the endpoint is a GET and that is what curl sends by default.